**Q: I've shipped a few Electron apps and now I'm sketching an AI helper that sits beside a Zoom call and takes notes. I assume the AI processing has to happen on a remote service?**

It doesn't have to. The Zoom plugin in Anthropic's knowledge-work-plugins repository covers this design in its Meeting SDK Electron skill as the "AI-assisted desktop meeting copilot" scenario, and the AI services there can be local or remote. The app joins the meeting via the Electron SDK. Raw data modules or AI-related modules then feed those AI services. The user sees the results in a side panel, which shows a live summary and extracted action items.